# A hosted server whose address differs for each customer

Priyanka's inventory product runs at a different web address for every customer, so she left an `http://` test address in her plugin's `.mcp.json`. Validation for the Claude plugin directory blocked it with **MCP server URL is not https**.

Each remote MCP server needs a `type` of `http`, `sse` or `ws`. Its `url` must be an absolute `https://` or `wss://` URL, a `${user_config.KEY}` reference to a value requested through `userConfig` in `plugin.json`, or `""` when the plugin has no fixed endpoint. A reference suits Priyanka:

```json
{
  "mcpServers": {
    "my-server": {
      "type": "http",
      "url": "${user_config.KEY}"
    }
  }
}
```

The developer portal also blocks a file that isn't valid JSON, reported as **.mcp.json can’t be parsed**, and any server entry that doesn't match the MCP schema.